**Summarizing a document piece by piece, then merging**

A long contract doesn't have to be sent to Claude in a single request. A developer can split the text into smaller pieces, ask Claude to summarize each piece on its own, and then combine those partial summaries into one summary of the full document. The pieces are called chunks, and the merged result is a meta-summary. In legal summarization on the Claude API, this chunk-then-combine technique goes by the name meta-summarization.